**Why does Claude in Chrome want the "debugger" permission? I'm not debugging anything. What else does it need to operate my browser?**

The `debugger` permission is what lets Claude control the browser when you ask it to complete a task: clicking buttons, typing text, and taking screenshots. Claude in Chrome requires it to install, along with these related permissions:

- `scripting` lets Claude read text on webpages.
- `tabs` lets it open, close, and switch between tabs.
- `tabGroups` puts the tabs Claude opens into a separate group with a different color, so you can tell them from your personal browsing.
- `system.display` tells Claude your screen size so that it clicks in the right places.
- `webNavigation` lets Claude intervene if it detects that you're on a high-risk website.